**Which duration a Managed Agents session's runtime cost is priced on**

Runtime cost for a session in the beta Claude Managed Agents API is based on the total time in which any of its threads held running status. A stretch where several threads work at once counts a single time, and a stretch with no running thread adds nothing. That cumulative duration, measured in seconds, is reported in the periodic `session.usage` snapshot as `usage.active_seconds`.